**How to send a Claude Messages API request with adaptive thinking and a tool (Python SDK)**

These steps produce a first request in which `claude-opus-5-6` has a lookup tool available and returns thinking text you can print.

1. Describe the tool. A definition has a `name`, a `description` and an `input_schema` written in JSON Schema. The Python SDK type for it is `ToolParam`.
2. Write a system prompt that asks Claude to reflect on each tool result before acting.
3. Put `thinking` and `tools` in the same `messages.create` call.
4. Inside `thinking`, set `type` to `"adaptive"` and `display` to `"summarized"`. The `display` value is what gives the thinking blocks text to print.

```python
client = anthropic.Anthropic()

get_record: ToolParam = {
    "name": "get_record",
    "description": "Get a product or supplier record by ID.",
    "input_schema": {
        "type": "object",
        "properties": {"id": {"type": "string"}},
        "required": ["id"],
    },
}

SYSTEM = (
    "After each tool result, reflect on what it shows and "
    "plan your next step before you act."
)

messages: list[MessageParam] = [
    {"role": "user", "content": "Will product MUG-7 sell out before a reorder lands?"}
]

response = client.messages.create(
    model="claude-opus-5-6",
    max_tokens=16000,
    thinking={"type": "adaptive", "display": "summarized"},
    system=SYSTEM,
    tools=[get_record],
    messages=messages,
)
```

Here the tool takes one required string, `id`, which identifies either a product or a supplier. If the model calls the tool, the response closes with that call and the question is still unanswered. Getting the answer takes further requests that return the tool's result.